Aiko looks after software for a small architecture practice and keeps an inventory of every tool the staff use. When a colleague asks to add a contract-signing extension to Claude, she wants to record all of its parts, including anything that runs at a set moment.

The Claude marketplace listing for the PandaDoc plugin shows one such item. Under "What's included", after the seven skills such as `pandadoc-contract-register` and `pandadoc-signing-velocity`, there is a component named `SessionStart`. Its description reads "Runs when a session starts", so its trigger is the beginning of a session.

Aiko's inventory entry for the plugin therefore has three kinds of parts: the official PandaDoc MCP server, the ready-made skills and the `SessionStart` component. The listing is at claude.com/marketplace/plugins/pandadoc.